**Adding and removing users in the Zoom Phone Dial by Name Directory**

Putting users into Zoom Phone's Dial by Name Directory is a POST request named `AddUsersToDirectory`, and taking them out is a DELETE request named `DeleteUsersFromDirectory`. Seeing who is in the directory is a GET request named `ListUsersFromDirectory`. Only the HTTP method changes between the three, because the Zoom Phone API routes all of them to one path with no path parameters:

```
/phone/dial_by_name_directory/extensions
```